**I mostly post on Bluesky and TikTok, and I assumed the Hermoso Social Scheduler plugin for Claude only covers the big Meta apps. Is that right?**

No, its reach is wider than that, and both of your networks are on the list. The Hermoso Social Scheduler plugin in the Claude marketplace publishes and schedules to connected accounts on ten platforms: Facebook, Instagram, Threads, X, LinkedIn, Pinterest, Bluesky, Telegram, YouTube and TikTok. Facebook, Instagram and Threads are there, but so are video platforms such as YouTube and TikTok and the messaging app Telegram. The condition is that these are your own accounts and that you have connected them, since the plugin publishes your own posts to your own connected accounts.